# Troubleshooting: personal Read deny rules in Claude Code don't block what you expected

A `Read` deny rule is an entry in `permissions.deny` that stops Claude from opening matching files. This entry covers rules kept in `.claude/settings.local.json` at the repository root, the location for rules that apply only to you.

**Symptom: a rule works from the root but misses paths when you start in a subdirectory.**

Loading is usually not the cause, since the root `.claude/settings.local.json` loads in every CLI session inside the repository whatever the starting directory. The pattern is the likelier culprit. A relative rule such as `Read(./**/vendor/**/*)` is anchored at the session's current working directory, even though the file holding it is at the root. Rewrite it as a `//`-absolute path:

```json
{
  "permissions": {
    "deny": [
      "Read(//absolute/path/to/repo/**/vendor/**/*)"
    ]
  }
}
```

**Symptom: the root file doesn't seem to apply from a subdirectory at all.**

There are cases where Claude Code doesn't use the repository root for this file, and Windows is one of them. The load-from-anywhere behavior doesn't hold in those cases.

**Symptom: denied files show up in search output.**

Check which tool ran the search. When `grep -r` or `find` runs in Bash over a directory containing denied files, those files are part of the output. For the built-in Grep and Glob tools, Claude Code tries to leave denied paths out, on a best-effort basis only.

**What the rules do reach.** Claude's built-in file tools are covered. Within Bash, coverage can extend to recognized file commands like `cat` or `head` given a denied path as an argument, and to redirection targets such as `< file`.